**Why can't I use a desktop extension in Claude Desktop since we applied the HIPAA configuration, and how do I get it approved?**

Desktop extensions are off by default in a Claude Enterprise organization with the HIPAA configuration applied. To use one, ask an Owner to add it to the Desktop extension allowlist in Organization settings > Connectors. Each extension has to be added individually. Being allowlisted changes only whether you can use the extension. Anthropic's Business Associate Agreement (BAA) doesn't cover desktop extensions, before or after an Owner allows them, even though the configuration brings local Claude Code and Cowork sessions themselves under the BAA. Keep protected health information (PHI) out of any desktop extension you use.